**A developer had Claude Code open on his phone when I applied the mobile restriction. Does his session die right away?**

Not always. When the Mobile app restriction setting (Team and Enterprise plans) is applied, Claude Code and Cowork screens that are already open can go on updating. Most stop within an hour. On some older app versions, though, an open Claude Code session has no time limit.

Claude for iOS has two similar gaps among the current limitations. If you chose Block unmanaged apps, some web content inside the app, artifacts for example, may still open. And on older Claude for iOS versions, files and images that were already on screen may remain openable.